Jonas, a game developer, typed "the save system is broken" into Claude Code and spent several exchanges answering questions about what broken meant. The crash happens only sometimes, after loading a level twice, and he had mentioned neither detail. When asking Claude Code to fix a bug, three pieces of information belong in the request. Tell Claude the command that reproduces the issue and gives a stack trace. Mention any steps needed to reproduce the error. Say whether the error is intermittent or consistent. A better message from Jonas would name the command he runs to trigger the crash, describe loading the level twice and then saving, and state that the failure appears on some runs but not on others.